**Decision guide: let the SDK resume, or write the loop yourself?**

A turn that uses Resumable Messages can be continued after a pause either by your own code or automatically by the SDK. The Claude API charges for every request of the turn that it serves, and retries are among them, so the choice determines where your spending control has to live. Rates are those of the model in use. Cloud platforms have their own cloud platform pricing.

**The SDK resumes automatically.** Set the SDK's limit on resuming requests. This control is a count of requests, which suits a team that can say how many continuations a turn should get.

**Your code resumes every pause.** Keep a running total of `usage` across the turn's requests, and stop when the total reaches a limit that you choose. This control follows consumption, which suits a team that thinks in tokens per turn.

**Settings that cap neither path.** Three settings look like turn budgets but each applies to a single request:

- `max_tokens`
- `server_timeout_minutes`
- `max_uses` on a server tool

A turn made of six requests is subject to each of these six separate times, so none of them bounds the total.

**What both paths share.** Resumable Messages is in beta and uses the beta header `resumption-2026-10-08`. It is offered under your agreement with Anthropic, for example the Commercial Terms of Service, together with the Beta Services section of the Service Specific Terms.